`scope.type` has one accepted value on `POST /v1/organizations/spend_limits`, and that value is `"user"`. The endpoint belongs to the Spend Limits API for Claude Enterprise organizations (Claude Console organizations cannot use it), and it writes a per-user override, meaning a spend limit for one specific member. Calling it takes an Enterprise Admin API key with the `write:spend_limits` scope. Defaults that apply to a seat tier, a group, or the entire organization are outside its reach and are configured in claude.ai settings.